Putting a plugin back in step with its marketplace's default takes a deletion, not another write. In the Claude Enterprise Plugins API, setting the organization-wide value of an organization-owned plugin stops inheritance even when that value matches the default. Removing the plugin's own organization-wide setting restores inheritance, including future changes to the default, and leaves group settings alone. The call is a `DELETE` on the plugin's `installation_settings/{target}` path with `{target}` set to `organization`, after which `organization_installation_preference_inherited` reads `true`.